# Worked example: a path-limited allow entry in Claude Tag

An admin uses the Claude Tag API (beta, Claude Enterprise organizations only) to add a domain entry, a rule that allows or blocks requests, to a Bundle attached to a Slack channel. The environment is hosted by Anthropic, and its network access setting already permits `example.com`. The channel has no other matching entries or credentials at any level.

```json
{
  "match": {
    "hosts": ["example.com"],
    "path_patterns": ["^/docs/"]
  },
  "action": {"type": "allow"}
}
```

Each of the following HTTPS requests goes through Agent Proxy, which applies the entry.

**`GET /docs/setup?page=2`** goes through. The RE2 expression sees the decoded path `/docs/setup`, without `?page=2`, and it matches.

**`GET /docs`** is refused. The pattern covers paths under `/docs/` and not `/docs` itself. With no match anywhere, the host decides, and an allow entry limits this host to some paths.

**`GET /private/docs/plan`** is refused for the same reason, because `^` requires the match to begin at the start. The pattern `/docs` would have admitted it, along with `/docs-old`, since patterns can match anywhere in the path.

**`POST /docs/setup`** is refused. The environment used to allow it, but the entry's default methods are `GET`, `HEAD` and `OPTIONS`. Another allow entry or a credential matching the `POST` would let it out.

Now suppose the workspace's Bundle blocks `example.com`. The first request still succeeds, because channel Bundles are checked before workspace Bundles and the search ends at the first match. Attach that blocking Bundle to the channel instead, and the first request is refused: at one level, a block outranks an allow.